The maker of a 3D-printing slicer added a stronger reviewer model to its coding agent and now asks what would make the extra consultations worth paying for.

With the advisor tool (beta, header `advisor-tool-2026-03-01`), a lower-cost executor model does the work and consults an advisor model along the way. On coding and agent tasks, this yields higher intelligence at similar cost when it cuts the total number of tool calls and the length of the conversation.

Two timings produce that improvement. The first call should come early, once a few exploratory reads, such as the toolpath source files, are in the transcript. On difficult tasks, a final call should follow after file writes and test outputs are there too. The developer prompts for these two moments; Anthropic's suggested system prompt for coding tasks reinforces the early call.